**Could you sketch the buffering logic for Managed Agents live previews in Python? I'm parsing the SSE JSON myself.**

Use the accumulate-and-reconcile pattern, which treats Claude Managed Agents preview text as a scratch buffer keyed by `(event_id, index)`. Create an empty entry on `event_start`, append on each `event_delta`, and throw the preview away when the buffered `agent.message` with the matching `id` arrives:

```python
previews = {}

def handle(ev):  # ev is parsed JSON; show() is your renderer
    if ev["type"] == "event_start":
        previews[ev["event"]["id"]] = {}
    elif ev["type"] == "event_delta":
        parts, d = previews[ev["event_id"]], ev["delta"]
        parts[d["index"]] = parts.get(d["index"], "") + d["content"]["text"]
        show(ev["event_id"], parts)
    elif ev["type"] == "agent.message":
        previews.pop(ev["id"], None)
        show(ev["id"], ev["content"])
```

Render the message's content in place of the preview, not after it. Also close any leftover preview on `span.model_request_end`, since an errored or interrupted turn may never deliver the buffered message.